**I've spent years telling juniors not to over-engineer a first version. Does Sachin Malhotra really think that rule is loosening?**

He does, with hedges. In his September 14, 2026 article on scaling test impact analysis at Anthropic, Malhotra wrote that over-engineering as a concept "is starting to slightly fade away, or at least the bar is moving much higher." His practical version is that teams can now start to account for 10-20x the perceived scale in their v0 designs, meaning the first version of a system. He attaches one condition: the budget has to allow for it. The redesigned test selection architecture he describes was itself more expensive to run than the single process it replaced.